**Checking on a paused run without losing the pending call**

Every few minutes, Andre's scheduler resumes a paused Claude Code session with the message "any update?" to see whether a reviewer has answered. Claude replies to the message, and the waiting tool call doesn't run.

The session paused because a `PreToolUse` hook, which runs before a tool call, returned `"defer"` in a `claude -p` run. If the answer isn't ready on resume, the hook can return `"defer"` again. The trouble is the message: when a prompt was sent with that resume, Claude answers it without the tool's result and doesn't run the call.

Andre drops the message and keeps the same permission host:

```text
claude -p --resume <session-id>
```

He keeps resuming without a prompt until the hook returns `"allow"` or `"deny"`.